The `termination-review` skill in Anthropic's employment-legal plugin, part of the claude-for-legal repository, makes a claim about when to seek legal advice. It tells non-lawyer users that "Employment is one of the practice areas where a short consult before the termination meeting consistently outvalues a post-termination claim defense." The sentence is the skill's own assertion, and it follows the advice on finding a legal professional through a regulator's referral service.